**Q: Writing a runbook. What can make a per-message effort request fail with a 400?**

Per-message effort is the beta Claude API feature that changes effort through a `system` message, and three causes belong in the runbook.

**Missing beta header.** Without `mid-conversation-output-config-2026-07-01`, the error is `messages.N.output_config: Extra inputs are not permitted`.

**Unsupported model.** Claude Fable 5, for example, returns `output_config.effort requires a model that supports per-turn effort; this model does not`. On Amazon Bedrock, unsupported models and Claude Opus 5 return `Extra inputs are not permitted`.

**Thinking turned off.** The error says effort cannot change when thinking is disabled. It affects Claude Opus 5 and Claude Haiku 5.5 with `thinking: {"type": "disabled"}`, and Claude Sonnet 5.5 with `thinking: {"type": "between_tools"}`. Omit `thinking` or send `thinking: {"type": "adaptive"}`.